A bioinformatics researcher runs her pipelines on a Linux server that has no browser. Her institute's Claude Desktop on 3P (the app on a third-party inference provider) signs her in to AWS through the `inferenceBedrockSso*` keys, and she wants to open a Code session over SSH on that server.

Code sessions over SSH to a Linux or macOS host sign in with an AWS profile belonging to the host. That profile must use the account and role configured in `inferenceBedrockSsoAccountId` and `inferenceBedrockSsoRoleName`. Each user sets one up on the host with this command:

```
aws configure sso --use-device-code
```

The command needs no browser on the host, so her server qualifies. A colleague who uses the same server sets up his own profile. None of this applies with the Bedrock Mantle provider, which ignores the `inferenceBedrockSso*` keys.